# Troubleshooting Code sessions in WSL with Claude Desktop on 3P

These entries apply to Claude Desktop on 3P (third-party deployments) on Windows devices where Code runs inside WSL.

**WSL sessions are blocked although nobody set a policy for them.** The boolean `disableWslSessions` ("Block WSL sessions", since 1.19367.0) exists because Windows endpoint policy does not reach inside WSL, and when it is unset managed devices block these sessions. On a device with any managed configuration, only a machine-wide `false` in `HKLM` allows them. The value has to come from an MDM profile; the local configuration file, a bootstrap server and the Admin Console cannot set it.

**A WSL session will not start under a folder list.** When `allowedWorkspaceFolders` (the folders that Claude can use) is set, the distro needs both bubblewrap and socat. Once the session runs, its shell commands can read the Windows drives under `/mnt`. Claude Code's server-managed settings, among others, can remove the session's sandbox and `blockReadsOutsideWorkingDirectories`.

**The shell sandbox is locked on.** Look at `allowedEgressHosts`, the list of hosts that chats, tasks and Code's sandbox may reach. Any list other than `*` locks any shell sandbox on. Leaving the key unset does the same, unless only a local file sets up the app and `blockReadsOutsideWorkingDirectories` is off. Claude Code managed settings usually win when they lack `parentSettingsBehavior: merge`.

**The corporate launcher never runs.** This is expected. `claudeCodeProcessWrapperEnabled` (since 2.7032.0) starts Claude Code through the launcher named by `processWrapper` in the device's Claude Code managed settings, but it is not used for sessions on a Windows device or in WSL, nor for tasks, connection tests or title generation.